`devcontainer.json` and `Dockerfile` split the work in the Claude Code reference dev container from the `anthropics/claude-code` repository. The `devcontainer.json` file declares the volume mounts, the capabilities passed through `runArgs`, the VS Code extensions, and `containerEnv`, the object holding environment variables for the container. The `Dockerfile` covers the base image, the development tools, and the installation of Claude Code. Among the `runArgs` capabilities are `NET_ADMIN` and `NET_RAW`, added so that a firewall can run inside the container.